**Does `/v1/environments` get different retention treatment than `/v1/agents` or `/v1/sessions`? It just looks like config to me.**

No. The data handling rules for Claude Managed Agents (beta) apply to all three endpoints:

- `/v1/agents`
- `/v1/sessions`
- `/v1/environments`

They share two statuses. For HIPAA, they are not eligible, and that status extends to every Managed Agents sub-feature. For Zero Data Retention (ZDR), they are also not eligible, with a single exception for self-hosted Managed Agents under Legacy ZDR. An environment is indeed the configuration for where sessions run, but its endpoint is listed under the same rules as the other two.